**Q: My MCP server is serverless, can't make outbound HTTP calls and can't keep connections open. Is there any way for it to deliver events?**

Use poll delivery. In SEP-3415, the Model Context Protocol (MCP) Events extension proposal created 2026-10-05, poll is the floor among the three delivery modes (poll, push and webhook). The client sends an `events/poll` request and receives a response, so the mode works for stateless and serverless servers with no outbound HTTP and no long-lived connections. It also suits clients behind NAT that have no public endpoint. The trade-off is speed: latency is bounded by the polling interval. Your server will also need a history or a buffer of events to answer poll requests from.